**Q: I keep my skill descriptions under 250 characters because Claude Code cuts them off there in the listing. That's still the limit, yes?**

No, 250 characters was the old cap. Claude Code 2.1.105 raised the skill description listing cap from 250 to 1,536 characters, so descriptions have far more room than you have been allowing. A cap still exists, and descriptions can still be truncated. To make that visible, the same release added a startup warning that appears when skill descriptions are truncated.